`user.define_outcome` (a task graded against a rubric) and `user.message` are chosen as follows when a Claude Managed Agents (beta) session or scheduled run touches outside systems:

- Changing records, such as filing, escalating or closing tickets: `user.message`.
- Producing a report, dataset or PR, even one that is then emailed or posted: `user.define_outcome`.
- Doing both: the artifact decides, so the outcome stays.